# Troubleshooting: Claude Code's Bash commands ignore direnv variables

**Symptom.** A project sets different environment variables per directory with direnv. They load in your own shell, but commands that Claude runs in Claude Code don't see them.

**Cause.** Claude's Bash tool doesn't pick up direnv's changes on its own.

**Fix.** Add two hooks (shell commands that Claude Code runs on lifecycle events) to `~/.claude/settings.json`. `SessionStart` loads the variables for the directory you launch in, and `CwdChanged` reloads them whenever Claude changes directory. Both write to `CLAUDE_ENV_FILE`, a file that Claude Code runs as a script preamble before each Bash command.

```json
{
  "hooks": {
    "SessionStart": [
      {
        "matcher": "startup|resume|clear|fork",
        "hooks": [
          { "type": "command", "command": "direnv export bash > \"$CLAUDE_ENV_FILE\"" }
        ]
      }
    ],
    "CwdChanged": [
      {
        "hooks": [
          { "type": "command", "command": "direnv export bash > \"$CLAUDE_ENV_FILE\"" }
        ]
      }
    ]
  }
}
```

**Variables are still missing in one directory.** Run `direnv allow` there. It is needed once in each directory that has an `.envrc`, so that direnv is permitted to load the file.

**The project uses devbox or nix.** Keep the same two hooks and replace `direnv export bash` with `devbox shellenv` or `devbox global shellenv`.

**The reload should follow particular files.** To react to specific files instead of every directory change, use a `FileChanged` hook with the same command and a `matcher` such as `".envrc|.env"`, which watches those two files in the working directory. Write real filenames separated by `|`: when Claude Code builds the watch list, it splits the value into literal names and doesn't evaluate it as a regex.